**Editing pass: three sentences struck from an internal wiki page on the Claude Compliance API**

A Claude Enterprise tenant consists of a parent organization, which centralizes identity, SSO, and SCIM, and the linked organizations under it. One team's wiki described how the Compliance API behaves in that setup. The editor replaced three sentences.

**Struck:** "Every organization admin can disable the Compliance API for their own organization."

**Replacement:** "A Claude Console organization with Enterprise Frontier Safeguards (EFS) can't turn off the Compliance API itself, because Safety Cases and Access Transparency need it. An organization that is unable to turn it off should ask its Anthropic account team or Anthropic support (https://support.claude.com)."

*Editor's reason:* the original overlooked EFS and left a blocked admin with nobody to contact.

**Struck:** "Disabling it at the parent disables it everywhere in the tenant."

**Replacement:** "Turning off the Compliance API for a parent organization leaves it on for linked Claude Console organizations with EFS."

*Editor's reason:* readers would wrongly treat the parent's setting as a way around the EFS restriction.

**Struck:** "Local session transcripts catch up once the Compliance API is re-enabled."

**Replacement:** "In a Claude Enterprise organization, local session transcript content isn't captured while the Compliance API is off. Capture resumes from the moment it is back on, and content from the off period can't be recovered."

*Editor's reason:* this was the most costly error, since it presented a permanent loss as a delay. An admin who believed it might pause the Compliance API for a week and then look for transcripts that were never captured.